`computer_toolset_20260801` is the computer use toolset to adopt when Messages API code migrates to Claude Haiku 5.5. It takes over from the `computer_20250124` tool in code that ran computer use on an earlier Haiku model. Amazon Bedrock offers one more choice: on that platform, `computer_20251124` works with Claude Haiku 5.5 as well as the toolset.